The value of `subject_prefix` on a Claude API Workload Identity Federation rule should name your organization or project plus the branch or environment. How it matches depends on its last character. If it doesn't end in `*`, it matches only a token whose whole subject equals the value. The field suits issuers that write the subject in one consistent format.